Automatically logged NPRMs (notices of proposed rulemaking) and user-initiated decisions about filing comments are recorded in their own file in the claude-for-legal regulatory-legal plugin from Anthropic. Reg-feed-watcher writes the former and the comments skill, the file's owner, writes the latter, so a schema change has to be carried into both of those consumers. Although it is a sibling of gap-tracker.yaml, the gap-surfacer skill leaves it unread and does not cross-reference it. The file is named `comment-tracker.yaml`.